A travel-expense bot has two habits: it trims old receipts out of earlier messages, and it spreads traffic across two unlinked accounts. Its developer is planning a move to Claude Opus 5.6 or Claude Sonnet 5.6 and asks whether either habit must change.

Both conflict with preserved thinking on these models. The prefix check, which confirms that the conversation before a replayed `thinking` block is unchanged, is applied on every account for Claude Opus 5.6 and Claude Sonnet 5.6. Trimming earlier messages fails that check whichever account sends the request. Their thinking blocks also work only in the account that produced them or one linked to it.

These rules are documented but not yet observed directly, so a test run is worthwhile. The developer should keep histories append-only and pin each conversation to its original account or a linked one.